No event missed and none handled twice: that is the goal when a Rust client resumes a Claude Managed Agents (beta) session whose stream ended or failed mid-turn. Keep the ID of each event you process, for example in a set. On resuming, restore the live connection first, then go through the session's past events, passing over the IDs in that set.

```rust
let mut handled = std::collections::HashSet::new(); // filled with IDs as events are processed

// after a drop, with events = client.beta().sessions().events()
let mut stream = events.stream(&session.id).await?;
let history = events.list(&session.id).auto_pager();
```

The pattern is known as lossless stream reconnect.